When a regional accounting firm moves one of its offices, Helen, who runs facilities, asks the in-house developer for a small tool that views, corrects and removes the emergency street addresses held in the company's Zoom phone system. The developer needs to know which permissions the tool should request.

The answer is in the Emergency Addresses group of the granular OAuth scopes reference that ships with the Zoom plugin for Claude. Scopes are the OAuth permission strings listed per Zoom Phone endpoint, and each of these ends in `:admin` or `:master`:

- List addresses: `phone:read:list_emergency_addresses`
- Get address details: `phone:read:emergency_address`
- Add one: `phone:write:emergency_address`
- Update one: `phone:update:emergency_address`
- Delete one: `phone:delete:emergency_address`

Listing and reading details are two different read scopes, so a tool that does both needs both, for example `phone:read:list_emergency_addresses:admin` and `phone:read:emergency_address:admin`.